# Worked example: redlining "30 days" to "60 days"

A document contains the sentence "The term is 30 days." and the number must become 60, recorded as a tracked change. The docx skill in the GitHub repository anthropics/claude-agent-sdk-demos uses this case to teach its "Minimal, Precise Edits" principle.

The XML vocabulary is small. `<w:del>` marks a deletion and `<w:ins>` marks an insertion. A `<w:r>` element is a run of text; in these examples it holds deleted words in `<w:delText>` and normal or inserted words in `<w:t>`.

```python
# BAD - Replaces entire sentence
'<w:del><w:r><w:delText>The term is 30 days.</w:delText></w:r></w:del><w:ins><w:r><w:t>The term is 60 days.</w:t></w:r></w:ins>'

# GOOD - Only marks what changed, preserves original <w:r> for unchanged text
'<w:r w:rsidR="00AB12CD"><w:t>The term is </w:t></w:r><w:del><w:r><w:delText>30</w:delText></w:r></w:del><w:ins><w:r><w:t>60</w:t></w:r></w:ins><w:r w:rsidR="00AB12CD"><w:t> days.</w:t></w:r>'
```

The bad version strikes out the whole sentence and types it again. The skill rejects this because repeating unchanged text makes edits harder to review and appears unprofessional.

The good version follows the pattern [unchanged text] + [deletion] + [insertion] + [unchanged text]. "The term is " stays, "30" is deleted, "60" is inserted, and " days." stays. Both unchanged runs carry `w:rsidR="00AB12CD"`, the original run's RSID value. The skill tells Claude to preserve that RSID by extracting the `<w:r>` element from the original and reusing it.

An edit like this one is handled inside the skill's redlining workflow, in which the tracked changes are planned in markdown before they are implemented in OOXML, the XML of the Word file. Related changes are grouped 3-10 to a batch so that debugging stays manageable and the work stays efficient. Each batch is tested before the next, and all planned changes must be implemented systematically.